**Decision guide: could you use Claude's Integrations, and for what?**

Integrations let Claude work with remote MCP servers across the web and desktop apps. MCP is the Model Context Protocol, an open standard connecting AI apps to tools and data. Three questions settle whether the feature was open to a given person in mid-2025.

**Which plan and which date?**

| Feature | As of May 1, 2025 | As of the June 3, 2025 update |
|---|---|---|
| Integrations and Research | Integrations and advanced Research in beta on Max, Team and Enterprise, with Pro to follow soon | Pro, Max, Ultra, Team and Enterprise |
| Web search | Globally available on all Claude.ai paid plans | Globally available on all Claude plans |

A Pro subscriber therefore had web search on May 1 but not Integrations, and had both as of the June 3 update.

**Was the service on the launch list?** Anthropic started with 10 popular services: Plaid, Linear, PayPal, Sentry, Square, Asana, Intercom, Cloudflare, Zapier, and Atlassian's Jira and Confluence. Stripe, GitLab and Box were not part of that first group. Anthropic named them as examples of companies whose Integrations would follow.

**User or developer?** A user discovers existing servers and connects them to Claude, and there is no need to pick only one, since any number can be connected. A developer can build and host a server that enhances Claude's capabilities.